Two models run through the same eval of a Claude-powered app, and one collects zeros because the eval's harness refuses the way it formats tool calls. Quoting the raw gap would present a rejection by the harness as weaker ability. The `/claude-api hillclimb` report avoids this by sorting each model's failures separately before stating any gap, then showing the figure both including and excluding the affected attempts. A failure of this kind, triggered by one model alone, is classed as a harness bug.